# Lab exercise: repair a Python script in three steps for Claude Sonnet 5.6

You inherit this Python SDK script, which runs on Claude Sonnet 4.6:

```python
response = client.messages.create(
    model="claude-sonnet-4-6",
    max_tokens=16000,
    thinking={"type": "enabled", "budget_tokens": 10000},
    messages=[{"role": "user", "content": "..."}],
)
```

**Task 1. Predict what happens if only the model ID changes.**

Answer: Claude Sonnet 5.6 returns a 400 error, because it rejects thinking budgets. The message begins `"thinking.type.enabled" is not supported for this model.` and points to `thinking.type.adaptive` and `output_config.effort`. Budgeted code from Claude Sonnet 4.5, Sonnet 4 or Haiku 4.5 fails in the same way.

**Task 2. Rewrite the request.**

```python
response = client.messages.create(
    model="claude-sonnet-5-6",
    max_tokens=16000,
    thinking={"type": "adaptive"},
    output_config={"effort": "medium"},
    messages=[{"role": "user", "content": "..."}],
)
```

Adaptive thinking leaves the amount of thinking to the model, and effort steers it. The other accepted values are `"max"`, `"xhigh"`, `"high"` and `"low"`.

**Task 3. A colleague proposes `print(response.content[0].text)` for the output. Find two problems.**

First, position zero is not reliably text. Any Claude Sonnet 5.6 response can open with `thinking` blocks, and the line breaks when one comes first. Select blocks by `type`.

Second, there may be no text block to print. Thinking on Claude Sonnet 5.6 is billed as output and uses up part of `max_tokens`, so a response can end with `stop_reason: "max_tokens"` before any text appears. The same limit is spelled `maxTokens` in the Java and PHP SDKs and `MaxTokens` in C# and Go.

```python
if response.stop_reason == "max_tokens":
    print("Stopped at the token limit")
for block in response.content:
    if block.type == "text":
        print(block.text)
```